**Reading saved responses: which code execution generation produced them?**

Logs of old Claude API traffic often keep the response and lose the request. With the code execution tool, which lets Claude run code in an Anthropic-hosted sandbox, the response still tells you which generation of the tool was in use. Look at the result type.

Here is a result block from a saved log:

```json
{
  "type": "bash_code_execution_tool_result",
  "tool_use_id": "srvtoolu_xyz789",
  "content": {
    "type": "bash_code_execution_result",
    "stdout": "   A  B  C\n0  1  2  3\n1  4  5  6",
    "stderr": "",
    "return_code": 0,
    "content": []
  }
}
```

The inner type, `bash_code_execution_result`, places this entry in the current generation. A type matching `text_editor_code_execution_*_result` would do the same, since both come from `code_execution_20250825` or later. An entry containing `code_execution_result` points the other way, to `code_execution_20250522`, the legacy version that could run only Python.

The type name narrows the answer to a generation and no further. Three versions are current: `code_execution_20250825`, `code_execution_20260120` and the latest, `code_execution_20260521`. They return the same response blocks, so a result type cannot single out one of them.

Request headers, where they were logged, give a second clue. The beta header `code-execution-2025-05-22` went with the legacy tool. From `code_execution_20250825` onward, no beta header is required.

The distinction matters for any script that parses these logs. Once an application leaves `code_execution_20250522`, the API stops sending `code_execution_result` blocks and sends the Bash and file operation types instead. A script that searches only for the old name finds nothing in entries written after the upgrade, even though the Python workflow itself needed no changes and kept running.